**Worked example: a paid latency lever under "No extra cost"**

A team runs `/claude-api latency-optimize` on a Claude support agent and keeps the default cost limit, "No extra cost". The figures below are illustrative. Today each task costs 10 cents in total, so the ceiling is 10 cents. Had the team picked "Up to double today's cost", the ceiling would be 20 cents, and "No cost limit" would remove it and put latency first.

One candidate is a paid lever, meaning a change that buys speed with money. Suppose it lifts a task to 13 cents. That figure alone does not rule it out, because the limit covers total cost per task and is not applied to each change separately. The lever may be tried together with savings that could bring the total back to today's cost or lower, such as a smaller model or fewer output tokens.

The team tests two pairings. The first combines the lever with shorter outputs, measures 9 cents, and matches today's score on the project's eval within normal run-to-run noise. It counts, since the measured total is inside the limit and quality held. The second pairs the lever with a smaller model, measures 8 cents, and scores clearly lower. Under the default quality setting, "No drop", that pairing is not kept, because only changes scoring at least as well as today survive.

If this project had no eval, neither verdict on quality would be possible. The timings could still be collected, and each would carry the label "quality not checked".